**The `failed` status**

A control whose `status` is `failed` in the response of `GET /v1/compliance/organizations/{organization_id}/security_posture`, an endpoint of Claude's Compliance API, has a current value that does not meet the recommended value. There is a second possible cause: an attestation that this endpoint does not return can also give a control the `failed` status. The status alone therefore does not prove that the current value falls short of the recommendation.